**Q: I'm in-house counsel and I've just set up the privacy-legal plugin from Anthropic's claude-for-legal repo. As far as I can tell, the per-client workspace feature starts out switched off. Have I got that right?**

Yes. Matter workspaces, which keep one client or engagement's context apart from every other, are off by default. In-house users have one client, so they run from practice-level context only and have no use for the feature. There are two ways for it to become active. The cold-start interview, which is the plugin's first-run setup conversation, turns workspaces on for users in private practice. Alternatively, a user can edit the `## Matter workspaces` section in the practice-level CLAUDE.md, the file that holds the plugin's practice profile.